**Why the newest events are missing after a poll**

*My job makes one Activity Feed call with `before_id`, stores the results, saves the cursor, and exits. After a long outage, the most recent Claude Compliance API events weren't there. Where did they go?*

They are probably in pages your job never requested. Each page is adjacent to the cursor you pass, so a catch-up walks forward toward the present one page at a time. When `has_more` is `true`, the unfetched pages are the newer ones, lying between that response's `first_id` and now. They stay unread until the loop finishes or the job runs again.

Change the job to keep requesting, with each `first_id` as the next `before_id`, and treat it as caught up only when `has_more` is `false`. Persist the cursor at that point and no earlier.